# Pull request comments: a C# wrapper around the thread helper

**Description.** This change wraps the helper for message threads (beta), which lets the Messages API keep a conversation for a short time so that later requests send only new messages. It targets the C# `Anthropic` package 13.2.0 or later and uses default helper settings.

```csharp
var thread = client.Beta.Messages.Thread(new ThreadCreateParams { ... });
var reply = await thread.Send(...);
```

**Comment 1, blocking.** `Messages` is a required member, even when the conversation starts empty. Write `new ThreadCreateParams { ..., Messages = [] }`. Note too that `Thread` is an extension method, found in `Anthropic.Helpers.Beta`.

**Comment 2, blocking.** The wrapper's summary says the helper "handles all thread errors". Under default settings, `thread_fingerprint_mismatch` and `thread_unsupported_request` both surface in our code, and nothing here catches them. Creating the helper with `continue_unthreaded` would make it respond to `thread_unsupported_request` by sending that turn and the later ones without `thread`. We still need a path for the mismatch error.

**Comment 3, discuss.** Defaults have a quieter cost. For a conversation the API can't store, the helper replays after `thread_not_found`, and the next continue request returns `thread_not_found` once more. Lacking `continue_unthreaded`, the helper uploads the full conversation on each turn from then on. With the setting, it stops sending `thread` for that turn and every following one.

**Comment 4, blocking.** The planned streaming path assumes automatic recovery from a broken connection. The helper has no retry for a dropped stream. Add a method that calls `Send` with no messages, which re-sends the interrupted turn.